**Four questions developers ask before writing a first Agent Skill**

An Agent Skill packages instructions for Claude in a `SKILL.md` file, which has frontmatter and a body, and it can point to additional files that Claude reads as needed.

*Should I begin by writing down everything Claude might need?*
No. Build evaluations before any extensive documentation. Instructions written up front tend to document imagined problems and prepare for requirements that might never materialize. Evaluations tie the Skill to failures that really occur.

*How will I know the Skill helps?*
Evaluations settle the question, because they are the source of truth for a Skill's effectiveness. Plan for some extra work, though: there is currently no built-in way to run them. You can create an evaluation system of your own.

*Do I need a special system prompt, or a skill about writing skills, before Claude can draft one?*
Neither is required. Claude models handle the Skill format and structure natively. A plain request to create a Skill yields properly structured `SKILL.md` content with appropriate frontmatter and body.

*Who checks the draft?*
A different instance does. The most effective process has one instance, called Claude A, help you design and refine the instructions, while other instances, called Claude B, use the Skill on real tasks. Claude B is a fresh instance with the Skill loaded. The split works because Claude models can both write effective agent instructions and identify what information an agent needs.